Farah maintains a documentation-review agent for her engineering team. She wants to adjust two of its built-in tools, the one for searching files and the one for reading them, and needs to know what she can set on each.

Her agent is an `anthropic_beta_bedrock_agent`, the resource in the Anthropic Terraform provider (public beta) that defines a Claude Managed Agents agent on Amazon Bedrock. Per-tool overrides go in the list `tools.agent_toolset_20260401.configs`. The `grep` entry and the `read` entry have the same shape, with two attributes, both optional: `enabled`, a Boolean that says whether the tool is available to Claude, and `permission_policy`, which governs whether calls are auto-approved or need confirmation.

```terraform
tools = [{
  agent_toolset_20260401 = {
    configs = [
      { grep = { enabled = true } },
      { read = { enabled = true, permission_policy = { always_allow = {} } } },
    ]
  }
}]
```